For a time-to-event primary endpoint, where applicable, the clinical-trial-protocol skill in Anthropic's anthropics/healthcare repository has the sample size section state the median time in the control group and in the treatment group, in months, and a hazard ratio (HR) calculated from those medians. It also gives the accrual period, the follow-up period and the number of events required. The statistical test it names is the log-rank test.